**Worktrees, plans, scratch files and memory in Claude Code**

Some files that Claude writes fall outside the protected-path rules even though they sit in a protected folder. In a session launched without `--restricted`, Markdown files in subagent memory (such as `.claude/agent-memory/`) and in the project's auto memory (such as `~/.claude/projects/<project>/memory/`) are exempt. So are a background session's own scratch files in `~/.claude/jobs/<id>/tmp/`, the current session's own plan files in `~/.claude/plans/` or a configured `plansDirectory`, and Claude's own git worktrees in `.claude/worktrees/`. These are among the exceptions to Claude Code's protection of `.claude`.